A graduate student in operations research has a logic problem with many constraints. She wants a first Python script in which Claude reasons about the problem carefully and lets her read how it approached the answer.

A basic extended thinking request to Claude Sonnet 5.5 does this. She installs the Anthropic Python SDK with `pip install anthropic`, sets the `ANTHROPIC_API_KEY` environment variable and runs:

```python
import anthropic

client = anthropic.Anthropic()

response = client.messages.create(
    model="claude-sonnet-5-5",
    max_tokens=16000,
    thinking={"type": "adaptive", "display": "summarized"},
    output_config={"effort": "xhigh"},
    messages=[{"role": "user", "content": "Your problem here"}],
)
```

Here `"adaptive"` lets the model decide how much to think. `"summarized"` returns a summary of the thinking, whereas the default `"omitted"` returns empty text. The `"xhigh"` effort steers how hard the model thinks and sits above the default `"high"`. The large `max_tokens` value leaves headroom, because thinking tokens count toward it.